**"End customer" in Claude Platform's zero data retention rules**

An end customer is a customer of a company that builds on Claude Platform and wants to offer its own customers zero data retention (ZDR). Before making that offer, the company must check which end customers are eligible. Eligibility has two parts, and both must hold: the end customer has a direct agreement with the company, and the end customer meets Anthropic's eligibility criteria. The check applies to certain models only.